**What order do the PHP calls go in so a Claude Managed Agents session can sign in to an OAuth MCP server?**

Create the vault, then the credential, then the session. In the Managed Agents beta, a vault stores MCP server secrets so that they stay out of the agent definition, which declares the server with no auth. The session picks the vault up through `vaultIDs`. The agent and environment below already exist.

```php
$vault = $client->beta->vaults->create(displayName: 'Alice');

$client->beta->vaults->credentials->create(
    vaultID: $vault->id,
    displayName: "Alice's Slack",
    auth: $auth, // the 'mcp_oauth' array: server URL, tokens, refresh settings
);

$session = $client->beta->sessions->create(
    agent: $agent->id,
    environmentID: $environment->id,
    asyncTools: ['type' => 'enabled'],
    vaultIDs: [$vault->id],
);
```